An admin panel for a museum's ticket-checking bot lets staff toggle individual browser abilities and type a custom description for each. The developer turns those form values straight into the request, and some combinations get rejected.

The bot uses `browser_toolset_20260801`, a client toolset on the Claude Messages API: one entry declaring fixed member tools that the application runs. Its `configs` object is narrow. Keys are member names, and each value accepts only `enabled` and `defer_loading`:

```json
{
  "type": "browser_toolset_20260801",
  "configs": { "screenshot": {} }
}
```

Here `screenshot` keeps its defaults, because an omitted member, `{}` and a restated default are equivalent. The API rejects an unknown member name, any other field (such as the custom description), and a `configs` that disables every member. When staff switch everything off, the panel should omit the entry. The same rules apply to `computer_toolset_20260801`.